**Trailing whitespace in a prefill (Claude 4.5 and earlier models)**

A prefill is text in an `assistant` message placed last in the `messages` array of a Messages API request, and Claude continues from it. Claude 4.5 and earlier models accept a prefill unless the model is retired on your platform. On these models, the prefill can't end with whitespace: the Claude API returns a 400 error if it does.

```python
# Accepted: the last character is "("
{"role": "assistant", "content": "The answer is ("}

# 400 error: the last character is a space
{"role": "assistant", "content": "The answer is "}
```